**The Contact Center Preflight Runbook in the Zoom Plugin**

The partner-built Zoom plugin in Anthropic's knowledge-work-plugins GitHub repository is a Claude plugin for planning, building and debugging Zoom integrations. Its Contact Center skill includes `skills/contact-center/RUNBOOK.md`, titled the Contact Center 5-Minute Preflight Runbook. A developer works through it before deep debugging, because it quickly catches the most common Zoom Contact Center integration failures. The file is a recommended operational convention and not a required skill file. The skill's entrypoint remains `SKILL.md`.

The first check is the integration path, and the runbook calls a wrong path the top source of confusion. It names three paths. A Contact Center app inside the Zoom client uses Zoom Apps SDK APIs and events, such as `getEngagementContext` and `onEngagementStatusChange`. A website embed uses the Contact Center web SDK/campaign script path. A native mobile app uses the Android/iOS Contact Center SDK binaries and service lifecycle.

Credentials come second. Chat, video and ZVA channels need an `entryId`, while scheduled callback and campaign/web-tag scenarios need an `apiKey`. For a Contact Center app built in the Zoom client, the app credentials and OAuth setup should be validated in Marketplace.

The runbook ends with a fast decision tree that maps symptoms to likely causes, and two of its branches touch on these early checks. When a Contact Center app has no engagement data, the tree points to missing SDK `config` capabilities or the wrong runtime context. When a channel UI does not open, it points to an invalid `entryId` or `apiKey`, a missing init, or a wrong service/channel mapping.